**Q: I'm summing `output_tokens` over all the requests in a resumed Claude turn. Do I need to subtract overlap so I don't double count?**

No subtraction is needed. With Resumable Messages (beta, header `resumption-2026-10-08`), where one turn is completed over several requests, no output counts toward `output_tokens` twice. Adding the values across the turn's requests gives you the output you are billed for.

One case does raise the total. If text is refused and another model starts that text again, you pay for the output of both models, even though the second model is redoing the same part of the answer.

Input is a separate matter: earlier output that the model sees on a resuming request is billed as input.